**Appendices of the initiating-coverage report**

The Appendices take pages 41-50 of the report defined by the Task 5 reference of Anthropic's initiating-coverage skill, in the anthropics/financial-services repository. They hold three things: data sources and references, detailed financial model assumptions, and additional supporting tables (extended projections, detailed comparable companies data, sensitivity analyses). Sources carry dates and are grouped as SEC filings with EDGAR links, earnings calls with transcript links, company materials, industry reports and news articles. The reference states in bold that "ALL URLs must be clickable hyperlinks".